**Could I download a half-uploaded deliverable?**

We fetch a Claude Managed Agents session's outputs as soon as they show up in the Files API list. I've been adding a long sleep before each download in case the upload is still going.

**Answer:** Remove that sleep. Once a file appears in the list, its upload is complete. The delay belongs before that point: output files are listed shortly after the agent finishes writing them, sometimes a few seconds after the session goes idle. If an expected file is missing, wait briefly and list again. Each list call filtered by `scope_id` (the session ID) needs the `managed-agents-2026-04-01` beta header, as Managed Agents is in beta.